# Code review: status updates for streamed tool calls

**Change under review:** a Python support agent on the Claude Messages API, running Claude Sonnet 5 (`claude-sonnet-5`), now streams its requests. The author updates the status line (the single line of text that users see while waiting) when `content_block_stop` arrives, and displays the tool's raw name.

**Comment 1: update earlier.** `content_block_stop` is the event that closes the tool call's block. In a streamed response the tool's name arrives first and the input follows in pieces, so the name is already in `content_block_start`, the first event of the `tool_use` block. Move the update there and the user sees the chosen tool as soon as the block opens.

**Comment 2: use the user's words.** The screen currently prints `lookup_project_status`. Map each tool name to a readable phrase, and hand the phrase to `on_status`, the function you write to show a string as the status line:

```python
STATUS = {"lookup_project_status": "Looking up project..."}

on_status(STATUS["lookup_project_status"])
```

**Comment 3: a delta is only a fragment.** A note in the change suggests reading the project ID from the first `content_block_delta` event. Each such event has a `delta` of type `input_json_delta` with a `partial_json` string, and the pieces can break anywhere. One call arrived as `{"project_`, then `id": "MEG-2`, then `026-0142"}`, which splits both a key and a value. The first piece holds no ID.

**Comment 4: other block types.** As of September 2026, current Claude models can add thinking blocks next to text and `tool_use` blocks. The Claude Academy code for streaming tool calls, written for Claude Sonnet 5, ignores them. Tie the status update to blocks of type `tool_use`.